In Claude Managed Agents, starting a session is how a developer runs an agent that was created or updated with `ant apply`. That command belongs to the `ant` CLI (version 1.30.0 or later) and keeps Claude API resources in sync with files in a repository. Once the agent has been applied, the session that runs it can be started in either of two ways: from the `ant` CLI or from an SDK.